arfiti-billing, one of the skills in the Arfiti plugin for Claude, runs billing for a single legal entity in the Arfiti finance system through the MCP tools and gets the usage that billing is missing. It runs the governed billing operation, then reads which contracts were billed, which were skipped and which were held, together with the reasons.